**Q: Rust project here. Where is the compaction option in Anthropic's Rust SDK? Failing that, is there a `compaction_control` field I can send over raw HTTP?**

Neither exists. Client-side compaction, where a long Claude conversation is summarized and replaced by the SDK, lives inside the `tool_runner` helpers. Anthropic's Rust SDK has no tool runner, so it doesn't support `compaction_control`. The CLI lacks a `tool_runner` helper too. Because the logic runs on the client, there is also no direct HTTP equivalent that you could send with cURL.

Server-side compaction is the option in all three cases: Rust, the CLI and direct HTTP calls. Anthropic's servers handle the compaction, and Anthropic recommends it over SDK compaction in general.